A product manager at a scheduling startup has heard the same rival's name in three meetings this week and wants a written analysis of that company before Friday. The competitive-brief skill covers this job. It belongs to the product-management plugin in Anthropic's GitHub repository anthropics/knowledge-work-plugins, and it creates a competitive analysis brief for one or more competitors or for a feature area. The plugin is designed primarily for Cowork, Anthropic's agentic desktop application, and also works in Claude Code. It installs with two commands:

```
claude plugin marketplace add anthropics/knowledge-work-plugins
claude plugin install product-management@knowledge-work-plugins
```

She then invokes the skill with this form:

```
/competitive-brief $ARGUMENTS
```

The argument is a competitor or a feature area, so she types the rival's name after the command. To compare one capability across several companies, she would name the feature area instead.